Suppose you are building a chatbot that passes user messages to Claude, while a colleague handles management of your organization on Claude Platform. If each of you uses an API key, you need different kinds. Sending requests to Claude is what a Developer API key is for, so the chatbot gets that one. Managing the organization is the purpose of the other kind, the Admin API key.